Skipping both the eligibility check and the eligibility mark is possible in Enterprise Frontier Safeguards (EFS), but only under specific conditions. You need to be on Claude Platform, the key and bucket need to be in your hands, and your answer to the end-user question has to be No. Those conditions place you on the path that uses one user profile for the whole application, and that profile may not be used outside the key and bucket that you hold.